**Air, Akeyless Security and Bay**

Air, Akeyless Security and Bay are Claude Compliance API integrations focused on securing AI agents. Air offers posture management, real-time runtime protection and supply-chain governance across endpoint, cloud and SaaS agents. Akeyless Security gives Claude agents secretless, just-in-time access to databases, cloud services and SaaS APIs, with a full audit trail of every action. Bay provides real-time visibility and enforcement for Claude across endpoints, containers and browsers.